**Welcome memo: your first day on the Claude integration (C#)**

Hi Marta,

Our inventory service talks to Claude through the Anthropic C# SDK, Anthropic's client library for reaching the Claude API from .NET applications written in C#. It asks for .NET Standard 2.0 or later, and it comes with `IChatClient` integration.

Add the library to your sandbox project from NuGet:

```bash
dotnet add package Anthropic
```

Afterward, look at the version number that landed in your project. It should be 10 or higher, because that is the range in which the `Anthropic` package is the official SDK. Versions 3.X and below carry the same package name but contain a community-built client from tryAGI.

You will see this line throughout our code:

```csharp
using Anthropic;

AnthropicClient client = new();
```

Nothing is passed to the constructor, so the client takes its settings from the environment. `ANTHROPIC_API_KEY` fills the `ApiKey` property, `ANTHROPIC_AUTH_TOKEN` fills `AuthToken`, and `ANTHROPIC_BASE_URL` fills `BaseUrl`. On your laptop, exporting a key is enough:

```bash
export ANTHROPIC_API_KEY="my-anthropic-api-key"
```

Skipping that step doesn't always break things. The client can also pick up a credential from a CLI sign-in or from Workload Identity Federation, so a machine with either of those can call Claude while `ApiKey` and `AuthToken` stay empty. A machine with no credential from any of these places gets a 401 error back from the Claude API. If your first run ends in a 401, check those three variables and your sign-in before you suspect the request code.

See you at standup,
Devon